To find out how many tokens an organization used and what they cost, call `/v1/organizations/analytics/usage` and `/v1/organizations/analytics/cost`. These endpoints cover Claude Console organizations as well as Claude Enterprise organizations. They are in beta and use the header value `analytics-usage-cost-2026-08-24`. Together they belong to the Usage and Cost Analytics API, which Anthropic launched on October 29, 2026.